**Blank rows at the bottom of my XLSX: the TRES contacts import ignores those, yes?**

Yes, they are skipped. The tres-import-contacts skill in the TRES Finance plugin for Claude Code reads XLSX workbooks with openpyxl, a Python library, and it notes that openpyxl reads empty rows at the end of a sheet. To keep those out of the import, the skill drops any row in which all values are `None` or empty. You don't need to delete trailing blank rows by hand before uploading. A row with an address but no name is a different case: it is skipped during validation because its Contact Name is blank.